# How to adjust, stop, or disable the advisor in Claude Code

The advisor is a deprecated Claude Code tool, turning off in January 2027, that lets the main model consult a second, typically stronger model. These steps run from the lightest control to the strongest.

## Change how often it is called

Claude Code has no setting that limits or forces advisor calls. Say in your instructions that Claude should consult more or less often during the task, or ask for a consultation directly:

```
consult the advisor before you continue
```

## Stop using it

Run the command below, or open the `/advisor` picker and choose **No advisor**:

```
/advisor off
```

Doing this mid-session doesn't invalidate the main model's prompt cache. Toggling `/advisor` in either direction keeps the cached prefix intact, unlike switching models. Guidance that the advisor returned is cached as part of the transcript on later turns. The advisor model's own read is never cached, so every call processes the whole transcript again.

## Disable the tool entirely

```bash
export CLAUDE_CODE_DISABLE_ADVISOR_TOOL=1
```

With this variable set, the `/advisor` command is unavailable and Claude Code ignores any configured `advisorModel`. Launching with `--advisor` is still accepted, but the flag has no effect.

## Watch for variables that remove it indirectly

The advisor depends on a feature flag that Claude Code fetches from Anthropic, unless the session runs on Claude Platform on AWS or Claude Models on Google Cloud (Anthropic managed). Setting `DISABLE_TELEMETRY`, or another variable that turns fetching off, means the session doesn't have the flag. On the Anthropic API, `CLAUDE_CODE_ENABLE_DEPRECATED_ADVISOR=1` makes the advisor usable without it. That variable needs Claude Code v2.1.353 or later and a restart.